**Q: For an account audit, the Mailchimp Skills – Automations.app plugin works from reports or settings that I supply, right?**

Right. The `mailchimp-account-audit` skill in the Mailchimp Skills – Automations.app plugin, which is listed in the Claude marketplace, audits a Mailchimp account from sanitized reports or from settings that the user provides. With that material, it prioritizes fixes in four areas: audience, campaigns, deliverability and automation. If you are taking over an existing Mailchimp account, for example, you could supply sanitized reports and the account's settings, and the skill would prioritize the fixes across those areas.